A written runbook is what the team behind a solar-panel quote generator wants: a command anyone can read and run to make the AWS key for their Claude data, in place of a series of screenshots.

The AWS CLI covers this step of setting up customer-managed encryption keys (CMEK) with AWS KMS. The key policy, which grants Anthropic's IAM role access, is saved first as `key-policy.json`. One command then creates the key, with `<REGION>` replaced by the key's region:

```bash
aws kms create-key \
  --region <REGION> \
  --description "Anthropic CMEK" \
  --key-usage ENCRYPT_DECRYPT \
  --policy file://key-policy.json
```

The runbook's final line should say which output to keep: `KeyMetadata.Arn`. That value is the key's ARN, and the person who adds the key in Claude needs it. On Claude Platform it gets pasted into the **KMS key ARN** field.